# Questions and answers: preparing and repeating feedback analysis in Claude

**Our survey export has blank cells and typos. Should we clean it before giving it to Claude?**
No. The Claude app works with messy feedback, including incomplete fields, typos, mixed formats and even handwritten notes that someone has transcribed. Formatting everything into perfect columns is wasted effort. Gathering a more comprehensive set of feedback is the better use of time.

**Which materials need to be uploaded?**
Upload whatever lives outside the tools connected to Claude. Common examples are NPS (Net Promoter Score) responses in CSV form, interview transcripts in PDF form, feedback forms and user research notes.

**How do files get into the conversation?**
Two methods work. The (+) button in the chat bar opens a browser for your files, and dragging files onto the chat box area drops them in directly.

**We run this analysis regularly. Must we explain the process every time?**
A workflow that you have refined can become a skill, which is a reusable package of your instructions, templates and preferences. Skills eliminate repetitive explanations and ensure consistent outputs for tasks that come up regularly.

**What should a feedback analysis skill contain?**
It should record where the data comes from, how the analysis is done and how the output is structured. Claude can help build it from a request like this one:

```text
Help me create a skill for analyzing user feedback. I want to capture where
I pull data from, my analysis methodology, and the output structure I
prefer—so I can reuse this process without re-explaining it every time.
```